**Questions about `tool_result` buildup: programmatic tool calling and context editing on Claude Platform**

*Which features deal with tool results rather than tool definitions?*

Claude Platform has four approaches to tool context bloat: tool search, programmatic tool calling, prompt caching and context editing. Each goes after a different source of pressure, so the choice should follow from where the tokens are being spent. When the growth comes from `tool_result` blocks, which carry the outputs of tool calls, the two relevant approaches are programmatic tool calling and context editing.

*How do those two differ?*

They act at different moments. Programmatic tool calling keeps intermediate results out of the conversation history in the first place. Context editing takes old `tool_result` blocks out of the history after they have done their job.

*What happens during programmatic tool calling?*

Claude writes a single block of code covering a whole sequence of tool calls, and Anthropic's code execution sandbox runs it. Picture a report that needs five function calls. The ordinary pattern is five roundtrips of `tool_use` and `tool_result`. With programmatic tool calling, Claude produces one script that invokes all five functions inside the sandbox, and none of the intermediate outputs is added to the history.

*When is it suitable?*

It suits chains of tool calls that can be executed as one script.

*And when is context editing suitable?*

It suits long conversations and agent loops in which early results have stopped being relevant. A loop can generate hundreds of intermediate results that mattered briefly and are now dead weight.

*Does trimming mean starting over?*

No. Context editing trims those stale blocks while the same conversation continues, with no restart.